**`forceLoginGatewayUrl` in Claude Code managed settings**

`forceLoginGatewayUrl`, when present in a machine's managed settings, makes Claude Code sessions on that machine Claude apps gateway sessions from startup. Version 2.1.265 (September 8, 2026) introduced this behavior, aligning the setting with `forceLoginMethod: "gateway"`. On such a machine, a leftover claude.ai login is not used, and neither is a leftover API key.